**`[user-id]` and `[post-id]` in Claude Code sandbox paths**

A bracketed directory name like `[user-id]` or `[post-id]` isn't treated as a pattern in Claude Code's `sandbox.filesystem` lists. In these names the character to the left of the hyphen sorts after the character to its right. As a result, `./app/[user-id]` covers only the directory with exactly that name, in every list and on every platform. This differs from `[slug]`, whose brackets also match one-character names in all lists on macOS and in `denyRead` and `allowRead` on Linux and WSL2.